Nine tools are available to Claude through one marketplace plugin for creating, deploying, and managing interactive Dash data apps. Four of them pair an action with a single app in their names: `create_app`, `publish_app`, `stop_app`, and `delete_app`. Another three are `get_app_logs`, `get_app_status`, and `get_app_thumbnail`. The remaining two are `list_apps` and `authenticate`. Together they make up the tool list of the Plotly Cloud plugin in the Claude marketplace.